After a month of private testing, a birdwatching log for iPhone is ready for release. It still authenticates to Claude with the key that its developer used while building, and she wonders whether she can leave that in place.

The app uses Claude for Foundation Models, the beta Swift package for Apple's Foundation Models framework on the OS 27 betas. Shipping with it calls for one of two setups: App Attest, or a proxy on her own back end. Both are chosen through the `auth:` parameter of `ClaudeLanguageModel`. The `.appAttest` mode ships without a back end, and `.proxied` routes requests through a server she runs. The `.apiKey` mode is for iterating during development.

She has no server, so App Attest fits. That choice adds a step: she needs to check the guidance on models and data retention before she settles on a model.